**Creating a session in Claude Managed Agents**

A session in Claude Managed Agents is one running agent instance in an environment, and it can be started in two ways. The two-step route creates the session, which provisions the sandbox and leaves it `idle`, and then sends an event to begin work. The one-call route passes `initial_events` at creation, up to 50 `user.message` or `user.define_outcome` events, and the session is created already `running`. The create fields are:

```
agent            (id string, pinned object, or overrides object)
environment_id
title
vault_ids[]
resources[]
initial_events[]
budget
```